**Q: My `ant` create command exited with code 1 because of a typo in `--transform`. Nothing was created, so I can rerun it, right?**

Don't assume that. The Claude API's `ant` CLI applies `--transform`, a GJSON path that reshapes output, after the request has been sent. A command that creates or changes a resource still does its work even though the transform failed, so check for the resource before running the command again.

When the expression finds nothing in a response body, the CLI writes an error and the body to stderr, leaves stdout empty, and exits with code 1. That rule applies to commands that return one resource and to list commands run with `--format raw`. Since the body went to stderr, look there to see what the API returned.